**Claude found that our activation dropped in one segment, but my team says "so what, it's a chart that went down." What am I missing?**

The analysis needs to be checked against what changed. Ask Claude in Claude Cowork to compare the metric movement with the changelog and Linear over the same time window. In prompt form: "check it against what shipped in the same window." Doing this turns a correlation into a causal hypothesis the team can act on, because the narrative now connects the drop to something that was shipped. If your changelog is a flat file, such as `changelog-apr.md`, put it in the working folder Claude reads from. Note that the result is a hypothesis about the cause.